A newly appointed head of engineering at a logistics company has to brief her board on how the company should take up AI agents, and her draft slides only compare what this quarter's tools can do. Ramp Chief Technology Officer Rahul Sengottuvelu addressed that habit in an "Office Hours with Boris Cherny" conversation titled "Building for the model that doesn't exist yet." Cherny, creator of Claude Code at Anthropic, asked what he would advise other CTOs who are figuring out how to adopt agents. Sengottuvelu granted the strength of the present: "We have great tools at our disposal." What people pay less attention to, he said, is the rate of change and how much things have been changing over the last few years. Following his advice, she would add slides showing how models have shifted across those years, next to the comparison of current tools.